Multi-step performance work for a single business or a single client can span several ad platforms, such as Google Ads, Meta Ads and LinkedIn Ads. The Windsor.ai for Paid Media plugin for Claude includes an analyst meant for that case, working with one business or client in Windsor.ai. Its name is `paid-media-analyst`.